**The first few events of my Claude Managed Agents session never show up in my Ruby listener. Does the stream replay what I missed?**

It doesn't. A session's event stream delivers only the events that occur after the stream opens, so anything emitted before you connected is absent from it. If your code sends the user message and connects afterwards, the early events can fall into that gap. Use the stream-first pattern: open the stream, then send.

```ruby
stream = client.beta.sessions.events.stream_events(session.id)

client.beta.sessions.events.send_(
  session.id,
  events: [{
    type: "user.message",
    content: [{type: "text", text: "Review the auth module"}]
  }]
)
```

With that order, the stream is already open when the message goes out, and you read the events with `stream.each`.